**Our tunnel's page has a Connect tokens section and nothing on it says Beta. Does that mean a special migration, or just an ordinary upgrade?**

Just an ordinary upgrade. In Claude Enterprise, when an MCP tunnel's page under **Organization settings > Tunnels** in claude.ai shows a **Connect tokens** section with no **Beta** badge and no **Beta token**, the tunnel already runs release 3.0.0 or later. Follow the standard procedure for upgrading to a new release, which begins with verifying the release's signatures and ends with a test tool call through the tunnel. Confirm all three signs first: the section is present, the badge is absent, and the token is absent. A **Beta token** points to a different starting point.